**Pre-launch check: will Anthropic accept my pod's token?**

*Shipping an AKS service that calls the Claude API next week. Can I test the token's lifetime before anything fails?*

Yes. From the pod, fetch the Entra-issued token, decode it, and subtract `iat` from `exp`. The Microsoft Entra tile in the Claude Console's **Connect workload** wizard creates the federation issuer with `max_jwt_lifetime_seconds` set to `7500`, so compare your result with 7,500 seconds.

If the result is higher, open the **Issuers** tab of the Workload identity page, edit the issuer, and raise `max_jwt_lifetime_seconds` to match. Until then, exchanges fail with an opaque `401` `authentication_error` whose message is `Authentication failed`. Keep the cost in mind: a higher value also leaves a leaked Entra token exchangeable for longer.